**Q: Our dashboard has "sourced" revenue and "influenced" revenue and I honestly can't tell them apart. How does the performance-report skill in Anthropic's marketing plugin separate the two?**

The test is whether marketing started the deal or had contact with it. The skill, published in the knowledge-work-plugins repository, defines marketing-sourced revenue as revenue from marketing-originated deals, and uses it to show marketing's direct contribution. Marketing-influenced revenue is revenue from deals that marketing touched, and it shows marketing's broader impact. Both appear among the skill's overall marketing/pipeline metrics, and neither comes with a benchmark range.